A contractor is writing a small HTTP wrapper that sets up groups for a client's Claude Enterprise tenant. While defining the wrapper's settings, she has to decide whether a version value must be supplied on every call or can be left blank.

On the Claude API's Create RBAC Group endpoint, `POST /v1/organizations/rbac_groups`, the `anthropic-version` header is an optional string. Her wrapper can treat it as an optional setting and attach it when a value is present. In a curl request the header is written like this:

```bash
-H 'anthropic-version: 2026-10-21'
```

The version travels as a header and not in the JSON body, which holds only the group's `name`. The wrapper works for her client because the RBAC Groups API is offered to Claude Enterprise organizations only.